**What goes into a modernization certificate**

"How to prepare for AI-driven code modernization projects," published by Anthropic on September 23, 2026 and written by Jonah Ezekiel and Lexie Tonelli, uses the word *certificate* for the set of conditions that every modernization change must meet. The contents depend on the target, meaning the end state of the modernization, but they usually draw from a common list that can be read in three groups.

The first group concerns tests and performance. The original test suite passes, and so do all the Claude-authored tests written during the modernization. Test coverage meets an agreed threshold, and performance benchmarks stay within an agreed bound.

A second group consists of reviews and scans. Independent adversarial reviews by Claude, each run in a fresh context window, find no blocking issues. Where there is a user interface, Claude-driven computer use finds no regressions. Static analysis and security scans show no new findings. Compiled targets must also build cleanly and pass type checks.

The third group covers parity and staging behavior. The current and target versions produce the same output from the same input, and that input can be live, recorded, or Claude-generated. Persisted state and wire formats round-trip between the two versions. Changes also run in staging for an agreed period with no regressions in error rates, latency, or alerts.

Older systems often have thin test coverage, flaky tests, and little telemetry, so the authors treat identifying such gaps as part of defining the certificate. When a strong certificate will be difficult to support, they say one of the most useful things to do at this step is to use Claude to build the missing evidence, for example a prod-parallel setup, a replay harness, or more tests.